Cutting Claude off from `acme/scoring` looked like a one-line change at a chess-tournament site: the repository appeared only among the writable ones, so the admin removed it there. The next read showed it under read-only.

A person can give one repository both write and read-only access in claude.ai. Get Bundle Repositories in the Claude Tag API (beta; Claude Enterprise organizations only) lists a repository with write access only in the Bundle's write access list, which hides the second grant. Removing it from that list alone makes it appear in the read-only list.

To remove both kinds of access, the admin sends both lists to Update Bundle Repositories without the repository, keeping every other entry:

```json
{
  "repositories": ["acme/pairings"],
  "read_only_repositories": ["acme/docs"]
}
```